Before recommending a plugin to his agency's account managers, Devon wants to know exactly which skills come with it, so he can match them to client work in Semrush.

The Claude marketplace listing for Semrush Skills - Automations.app shows six skills under "What's included":

- `semrush-api-budget-review`
- `semrush-backlink-audit`
- `semrush-backlink-gap`
- `semrush-keyword-gap`
- `semrush-keyword-research`
- `semrush-on-page-opportunities`

Two of them concern backlinks, one reviewing Semrush Backlink Audit findings and one planning Backlink Gap analysis. Two concern keywords, one planning Keyword Gap comparisons and one planning Keyword Magic Tool research. Of the remaining pair, `semrush-on-page-opportunities` prioritizes On Page SEO Checker ideas, and `semrush-api-budget-review` plans a review of API quota, entitlement, licensing and read-only queries without executing requests. Devon can point each manager to the skill that matches the Semrush tool in use.